**Q: Same tool called twice in one turn, different arguments. How does Claude tell which output belongs to which call?**

By ID. Every `tool_use` block in a Claude API response has an `id`, and the `tool_result` block that answers it repeats that value in its `tool_use_id` field. Two `get_weather` calls share a name, but each result points to its own call through that ID.

In Python, where `tool_use` is one of the blocks from `response.content` and `result` is your tool's output for it:

```python
tool_results.append(
    {"type": "tool_result", "tool_use_id": tool_use.id, "content": result}
)
```

Watch the two field names: it is `id` on the request block and `tool_use_id` on the result block. Build one such result per call and send them all in the next user message.